The PopHIVE plugin for Claude, which provides harmonized US public health surveillance data from the Yale School of Public Health, has seven tools. Its Claude marketplace listing names them in this order:

- `get_overview`
- `get_current_status`
- `get_trend`
- `get_map`
- `compare`
- `get_coverage`
- `get_data`

Six of the names begin with `get_`, and `compare` is the only one that does not.